Upgrading a tool-calling app from Claude Haiku 4.5 to Claude Haiku 5.5 removes 210 tokens of per-request overhead under `tool_choice` `auto` or `none`, a drop from 496 to 286. Under `any` or `tool` the saving is 182 tokens, from 588 down to 406. All four numbers assume that the Claude API request supplies one tool or more, and they describe the tool use system prompt that the API inserts on its own.